**Worked example: registering a Google Cloud KMS key with the Claude API**

An administrator wants a CMEK (customer-managed encryption key) config for the organization's own key in Google Cloud KMS. The Claude API call is `POST /v1/organizations/external_keys`, and a Google Cloud key needs two fields in `provider_config`: `type` equal to `"gcp"`, and `key_name` holding the Cloud KMS key's full resource name.

```bash
curl https://api.anthropic.com/v1/organizations/external_keys \
    -H 'Content-Type: application/json' \
    -H 'anthropic-version: 2026-10-21' \
    -H "Authorization: Bearer $ANTHROPIC_API_KEY" \
    -d '{
          "provider_config": {
            "type": "gcp",
            "key_name": "<full resource name of the Cloud KMS key>"
          }
        }'
```

The first attempt runs inside a Claude sandbox with restricted network access. It fails with HTTP 403, and `error.details.error_code` reads `sandbox_egress_restricted`, because a restricted sandbox may not make this request. The request body isn't the cause. The administrator has two remedies, sending the call from a sandbox with unrestricted network access or sending it from outside any sandbox, and reruns it from a laptop.

Later the administrator reviews the config's `attachment` field, whose `type` tells whether a Workspace encrypts its data with this config. While it says `"unattached"`, the config does nothing: the encryption path ignores it, and deleting it is allowed. Once a Workspace uses it, the value is `"attached"`. Archiving that Workspace leaves the value unchanged, as the archived data is still encrypted under the config. Deleted Workspaces are the ones that no longer count.